**Q: We have a Google Cloud service account and want Claude Tag sessions to call Google APIs as a particular Workspace user. Which Bundle credential fields cover that?**

That's the `"gcp_service_account_key"` auth type. Claude Tag gets an access token with your Google Cloud service-account key and sends that token to the service. The `scope` field holds one or more OAuth scopes separated by spaces. The `subject` field is the email address of the Google Workspace user to act as, and null acts as the service account itself.

On the Claude API's beta Update Bundle Credential endpoint, changing `subject` requires the `key` as well:

```json
{
  "auth": {
    "type": "gcp_service_account_key",
    "subject": "reports@example.com",
    "key": "<service account JSON key file>"
  }
}
```